"OAuth-only" marks Claude Admin API endpoints that require an `org:admin` OAuth token, sent as `authorization: Bearer`, and do not accept an API key. Service accounts (`/v1/organizations/service_accounts`), federation issuers (`/v1/organizations/federation_issuers`) and federation rules (`/v1/organizations/federation_rules`) all fall in this group. An Admin API key (`sk-ant-admin...`) covers most other endpoints, but these three resources reject it.